A developer building a virtual talk-show set wants each guest cut out of their room and placed on a rendered stage. She has a mask arriving with each frame but doesn't know which numbers mean "keep" and which mean "remove."

The Zoom plugin's raw video capture guide for the Zoom Windows Meeting SDK, in Anthropic's knowledge-work-plugins repository, describes the alpha buffer as a grayscale mask. White (255) is the foreground, meaning the participant's body. Black (0) is the background to be removed. Gray values in between are for edge blending.

The mask exists only when alpha channel mode is enabled, which requires being the meeting host with a raw streaming token. Inside the frame callback, she reads it like this:

```cpp
char* alphaBuffer = data->GetAlphaBuffer();
unsigned int alphaLen = data->GetAlphaBufferLen();

if (alphaBuffer != nullptr && alphaLen > 0) {
    ProcessWithAlphaMask(data, alphaBuffer, alphaLen);
} else {
    ProcessNormalFrame(data);
}
```